**Q: My understanding is that the claude-for-legal DPA review only fits the jurisdictions we configured, so a deal involving data subjects elsewhere might not be covered. Is that correct?**

Yes. The privacy-legal dpa-review skill, which reviews Data Processing Agreements (DPAs), assumes the jurisdictional scope specified in your configuration. It notes that privacy rules, response deadlines and lawful bases vary materially by jurisdiction, contrasting GDPR, state consumer privacy laws and sectoral law. Its warning covers all three parties: if the controller, the processor or the data subjects are in a different jurisdiction than the one configured, the review may not apply as written.